**Q: Sending logs into Datadog goes to `api.datadoghq.com` like everything else, correct?**

Not for log ingestion. The endpoint reference in the `datadog-api` skill, part of the datadog plugin in Anthropic's claude-tag-plugins repository, lists `POST /api/v2/logs` as the call that ingests logs, and it notes that this call uses a different host from the usual `api.` one:

```
http-intake.logs.${DD_SITE}
```

`${DD_SITE}` stands for your organization's Datadog site. The change of host applies to ingesting logs with `POST /api/v2/logs`. Calls that read logs, such as `POST /api/v2/logs/events/search`, go to the normal `${DD_API}` base URL, which is `https://api.datadoghq.com` on the US1 site.